`api.wif.audience` is the Helm chart setting for the audience used when the setup component of an MCP tunnel on Claude Platform (research preview) exchanges an OIDC JWT through your federation rule. The chart's default audience is `api.anthropic.com`, with no scheme. If your rule's audience is `https://api.anthropic.com`, set `api.wif.audience` to match it.